**`/help` and `/exit` in Claude Code**

`/help` shows the commands available in Claude Code, and `/exit` closes the program. Both are session commands, so they are entered inside Claude Code once it is running in the terminal.

```text
/help
/exit
```

A keyboard alternative exists for leaving: pressing Ctrl+D twice exits Claude Code just as `/exit` does.